**Worked example: "Can Claude reach Datadog from this channel?"**

An engineer asks this about a Slack channel where Claude Tag is active. Claude Tag is the Team and Enterprise product that has Claude working in Slack with its own accounts in connected tools. Its access is set on scopes: the organization-wide `Slack` root, each workspace and each channel.

1. **Find the channel.** In the admin console, go to the Channels tab under Claude's access and search by channel name or ID. The channel is already there, because adding Claude Tag to a channel in Slack creates its scope automatically.
2. **Read the Claude's access table.** On a channel's page, this table is the resolved result: the union of the channel's access bundles, the workspace's and the root's. If Datadog appears among the connectors, the channel reaches it, and the Inheritance column names the source. There is no need to trace inheritance by hand.
3. **Note what the table leaves out.** It describes the channel's shared work through Claude Tag's own connections. The engineer's personal connectors are not listed.
4. **Work out which credential acts.** Suppose both the workspace and the channel bind a Datadog credential. Claude Tag uses the narrowest scope's credential, here the channel's, and it does not fall back to the workspace's.
5. **Grant access if it is missing.** `Add` on the table gives the channel a single item without creating a bundle.

Binding only one credential per host in each scope keeps the table one-to-one, which makes it readable for admins and for a security review.